Priya, a backend engineer at a logistics firm, has been told that her team will reach Claude through Google Cloud's Vertex AI. She wants structured training built around that setup, and she wants to know which model the lessons assume so that her answers match the assessments.

The Claude Academy course "Claude on Google Cloud" fits. It teaches the use of Claude through Vertex AI, and the model it uses is Claude Haiku 4.5. That matters at quiz time: the course's "Quiz on features of Claude" tells learners to answer for Claude Haiku 4.5. When a question there asks how a feature behaves, Priya should think of Claude Haiku 4.5 specifically, even if her team later works with a different Claude model.